Cutting scope is the prescribed fix when a product roadmap promises more than a team has capacity to deliver. Pretending that people can take on extra work is ruled out as a solution, and since the commitments exceed capacity, something has to give. This guidance comes from roadmap-update, a skill for creating, updating and reprioritizing roadmaps in the product-management plugin that Anthropic publishes in anthropics/knowledge-work-plugins on GitHub.